A staff engineer has written a long document of hard-won performance tips and cannot decide how to get it to other developers and their coding agents.

Vercel faced the same choice. One of its web engineers wrote down everything he knew about performance and making things feel fast, producing a whole "web bible." Andrew Qu, Vercel's Chief of Software, said publishing it as docs on the blog felt too slow, and an MCP server felt too heavy for what was basically documentation. Anthropic's Skills had come out only a couple of months earlier, so Qu helped rebundle the contents as a skill with nested directories. Announced as a React best practices skill, it was the first skill Qu helped build. It drew millions of impressions, which Qu read as people wanting best practices in a portable, quick format.